With a draft due to his supervising attorney tomorrow morning, a third-year student in a consumer protection clinic has a dozen citations and one evening to check them. Which should he pull first?

The tags in the draft tell him. Claude for Law School Clinics, the legal-clinic plugin in Anthropic's claude-for-legal repository, sorts citations into tiers so that verification time goes where it matters. A citation retrieved through one of its research connectors, CourtListener or Descrybe, carries a tag naming its source and can be traced back. One that came from the model's knowledge or from web search is marked `[verify]` or `[verify-pinpoint]`, and it should be checked against a primary source before anyone relies on it.

He starts with the marked ones. The rest still need review, since the plugin's README says that ABA Formal Opinion 512 requires verification regardless.